Netlify Enterprise is described in its Claude Marketplace listing as a secure, governed platform for every team. The features named are SSO (single sign-on), role-based access, audit logs and enterprise-grade security. According to the listing, these exist so that AI-built projects meet the same bar as everything else an organization ships.